**What belongs on a machine without sessions**

When you apply the runner egress rule, which restricts outbound traffic from Claude Code self-hosted runners, some components must sit outside its selection and be given direct access to the Anthropic API, because their traffic does not pass through the self-hosted Agent Proxy. Their place is a machine that has no sessions or a Kubernetes namespace that has no runners. The components in question are the runner orchestrator and its `spawn-runner` hook.